**Q: We're on GitLab. I ran `/code-review --comment` on a merge request, and the findings showed up in my terminal instead of on the MR. What am I missing?**

Check first whether `glab`, GitLab's CLI, is installed. For a GitLab merge request, Claude Code posts `--comment` findings through `glab`, and when `glab` isn't installed, Claude prints the findings in the terminal instead. Check your version too, because posting to GitLab requires Claude Code v2.1.257 or later.

With both in place, pass the merge request as its URL or a `!123` reference:

```text
/code-review --comment !123
```

On GitLab the findings arrive as a single note on the merge request, whereas a GitHub pull request gets inline comments.